Running an agent on a cron schedule is possible through the Claude API, through Claude Platform on AWS, and through Claude Models on Google Cloud (Anthropic managed). The feature is called scheduled deployments and belongs to Claude Managed Agents. Whichever supported model the agent uses, the status is the same: beta. Requests therefore need a beta header, and its value is `managed-agents-2026-04-01`.